For legal research across millions of court records, the Claude marketplace lists a plugin that links Claude to a platform run by the Free Law Project. That platform is CourtListener, and the marketplace entry goes by the same name. Someone looking for a way to bring the Free Law Project's research platform into Claude would therefore look for the entry titled CourtListener.